**Q: When a part has no current routing, what does Claude for Manufacturing draw on from the plant profile to quote it?**

It reads the `### Machining data` section, which is site-scoped. Two skills use it in that situation: `quote-build`, in its hours ladder, and `rfq-to-quote`, in its design step.

The section holds a machine-class table with work centers, cell, setup hours, tool change minutes and basis. It also holds cutting data by material and tool class, giving SFM (surface feet per minute), chip load in ipt (inches per tooth) and basis. A variance flag threshold and a stale interval complete it. Basis is either `measured` or `assumed`.